**Hi! I'm writing my first MCP client and I want to ask a server what skills it's got. What message do I send?**

Send a `skills/list` request, which is the discovery method of the Model Context Protocol (MCP) Skills extension. Do so only after seeing the server declare `io.modelcontextprotocol/skills`.

```json
{
  "jsonrpc": "2.0",
  "id": 1,
  "method": "skills/list",
  "params": {}
}
```

The response's `result` contains a `skills` array with the skill entries.

Don't copy this request as is. It uses protocol revision `2026-07-28` or later and omits `_meta` for brevity, but every request MUST include the required request metadata, so add it before sending.